Vercel Passport is presented in Vercel's Claude Marketplace listing as a way to govern and secure apps created with Claude. According to the listing, it automatically gates every app behind the organization's IdP, short for identity provider, the system that an organization uses to verify who its users are.